A backend engineer named Tomasz rarely lets his hands leave the keyboard. While working in Claude Code's fullscreen mode, he wants to highlight a few lines on screen and follow a link shown there without reaching for the mouse. Two shortcuts that shipped the week of December 14–18, 2026 do this. With the prompt empty, he presses Shift+Left, which gives him a cursor that he can select text from. When that cursor is on a link, he presses Ctrl+] to open the link under it. The empty prompt is part of the instruction: Anthropic's changelog specifies pressing Shift+Left at an empty prompt, so Tomasz uses the shortcut before he starts typing his next message.